Hex values that can be found only by searching the live API identify the actions in a Falcon Fusion workflow. These action IDs therefore have to be looked up when a workflow is written. The Claude marketplace listing for the CrowdStrike Falcon Fusion plugin says that the plugin has Claude discover the real IDs from the live API and that it never fills in a placeholder or a guess.